When a browser test crashes, a QA agent's runner has only a screenshot to show, and sometimes it has nothing at all. The developer plans to report the crash to `claude-opus-5-6` with that image alone, or with a blank body.

The Claude Messages API has a way to flag the error: a `tool_result` block with `status: "failed"`, which says that the call has ended with an error and means the same as `is_error: true`. Both forms share a rule about `content`. It must be text, and it can't be empty. An image-only result and a blank result both break that rule.

The runner therefore writes a sentence about what went wrong, with a fallback message for silent crashes. The block carries no `is_error` field, because it can't appear together with `status`.

```json
{ "type": "tool_result", "tool_use_id": "toolu_01", "status": "failed", "content": "The checkout test crashed before it produced any output." }
```